A product manager asks Claude, through the Slack plugin, how the team arrived at its decision to delay a feature: who argued for what, and where it was discussed. One query is unlikely to pull all of that together.

The slack-search skill, found in the partner-built Slack plugin in the GitHub repository anthropics/knowledge-work-plugins, tells Claude "Don't rely on a single search." Complex questions are to be broken into smaller searches in a set order. The topic is searched first. Then come searches for specific people's contributions, and after that, searches in specific channels.

For the delayed feature, the order would be a search on the feature itself, then searches for what particular teammates wrote about it, and finally searches inside the channels where the discussion took place.